**`Poll: Authentication failed (401)` from `claude remote-control`**

`Poll: Authentication failed (401)` is part of the error that a Claude Code `claude remote-control` server prints when its connection's credential has expired and it still can't sign in. The server stops after printing it. Recovery has two steps. Sign in again in the way that the second sentence of the `Remote Control could not renew this computer's connection` warning describes, then return to the terminal where the server stopped and start it again:

```bash
claude remote-control
```